JetBrains integrated Claude into its suite of development tools to power AI-enhanced coding features in three areas: documentation generation, user-driven refactoring and agentic workflows. On the last of these, Anthropic's JetBrains case study said that Claude excelled in complex scenarios. Its example was applying GraalVM to a Gradle project, which it called a notoriously complex task. The case study does not state which Claude model version was used.